# Briefing: Audio and Screen Sharing in the Zoom Video SDK for Web

**Scope.** This briefing covers what the Zoom plugin's Video SDK for Web guide, in Anthropic's knowledge-work-plugins repository, says about audio and screen sharing.

**Entry point.** Both features live on the Stream, the media object returned by `client.getMediaStream()`, where `client` is the SDK's `VideoClient`. Timing matters: before `await client.join(...)` the method returns undefined, so code joins first and then runs `const stream = client.getMediaStream()`.

**Audio calls.** The stream offers `startAudio()` to begin audio, `muteAudio()` to mute and `unmuteAudio()` to unmute.

**Sharing calls.** A user begins sharing with `startShareScreen(canvas)` and ends it with `stopShareScreen()`. Viewing someone else's share uses `startShareView(canvas, userId)`.

**Element type.** The element passed to `startShareScreen()` is not always a canvas. The method `stream.isStartShareScreenWithVideoElement()` settles the choice: true calls for an HTMLVideoElement, and otherwise the code supplies an HTMLCanvasElement.

```javascript
if (stream.isStartShareScreenWithVideoElement()) {
  await stream.startShareScreen(videoElement);
} else {
  await stream.startShareScreen(canvasElement);
}
```

**Events.** Although the calls run on the stream, subscriptions are made on the client with `client.on()`. The audio events are `current-audio-change`, `active-speaker` and `host-ask-unmute-audio`. The share events are `active-share-change`, `peer-share-state-change` and `passively-stop-share`. The same method serves features outside the stream, with `chat-on-message` for chat, `recording-change` for recording and `caption-message` for transcription.